**`retry_status.type` on a thread's `session.error`**

`retry_status.type` tells a Claude Managed Agents client (beta) whether a workflow run's thread survived a model error. A workflow run executes an agent-written program whose agents work in threads, and a thread's own stream can get a `session.error` of type `model_rate_limited_error` (a model request was rate limited) or `model_overloaded_error` (the model is overloaded). The value `retrying` means that the server is retrying the request and the thread is still working. The value `exhausted` means that the thread has failed.